Seeing `failed` on an automatic control does not reveal whether an attestation lies behind it, since that `status` looks like the one the automatic check produces. The Compliance API's Security posture endpoint may show only that, or no trace at all, for an attestation it omits on such a control. If the attestation's activity is also absent from your SIEM store, the daily Security posture check will not find the gap.